**Score parsing and selection in `rank_documents`**

`rank_documents`, the Python ranking method in the Claude Cookbook's Summary Indexed Documents example, turns the replies from `claude-haiku-5-5` into an ordered result. A regular expression finds the relevance number in the reply text, which the guide's `get_text` helper returns, and a reply with no number scores 0.0. NumPy's `argsort`, reversed and cut at `top_k`, picks the best documents, returned as (document id, score) pairs.

```python
match = re.search(r"\d+(?:\.\d+)?", get_text(response))
ranked_score = float(match.group()) if match else 0.0
ranked_scores.append(ranked_score)

# after all summaries are scored
ranked_indices = np.argsort(ranked_scores)[::-1][:top_k]
return [(self.documents[i]["id"], ranked_scores[i]) for i in ranked_indices]
```